`ANTHROPIC_WORK_SECRET` supplies the per-session secret when `EnvironmentWorker.handle_item()` is called without one. The method, from the Anthropic SDK, services one already-claimed work item in a self-hosted Claude Managed Agents environment, and its other omitted arguments have fallbacks too. IDs are read from `ANTHROPIC_WORK_ID`, `ANTHROPIC_ENVIRONMENT_ID` and `ANTHROPIC_SESSION_ID`. The key comes first from the worker's own `environment_key` and only then from `ANTHROPIC_ENVIRONMENT_KEY`.